**Managed settings in Claude Code**

Managed settings are the Claude Code configuration that belongs to the organization, as opposed to one developer's personal files or a repository's committed `.claude/settings.json`. They reach Claude Code from one of three places: the admin console, MDM, or a `managed-settings.json` file. A managed setting is deterministic, meaning Claude Code applies it itself instead of leaving the decision to the model. A security team's policy belongs in managed settings.